A background job at a poster printing shop collects Claude's reply piece by piece in a home-made buffer, waits for the last fragment, joins everything, and only then looks for the ticket's category. Nothing is done with the partial text.

That buffer can go. Streaming delivers a response incrementally, while Anthropic's Python deployment example for ticket routing parses the whole response at once to pull out the summary and the intent (the category label). For that reason it makes a non-streaming Messages API call to Claude Haiku 5.5:

```python
message = client.messages.create(
    model="claude-haiku-5-5",
    max_tokens=2048,
    output_config={"effort": "low"},
    messages=[{"role": "user", "content": classification_prompt}],
    stream=False,
)
```

With `stream=False`, the code receives `message` and runs its regular expressions for the `<summary>` and `<intent>` tags over the full text. Check for `message.stop_reason == "refusal"` first, because a declined response has no complete text to parse.